Files named `DIR/r3_q1.md`, `DIR/r3_q2.md` and onward, found in the run directory of a math-proof siege run, each hold one route committed to a full proof attempt. Their number never has to reach the limit of `{MAX_COMMIT}`: a route earns a file only if it has something concrete, so a smaller set is acceptable. The judge sub-agent writes them under the SELECT BRIEF of the `/math-proof:siege` skill, part of the math-proof plugin for Claude Code.